To find the rules on approval gates, computed figures, replies and saved pages, or live dashboards, which every skill links, look in `shared/`; contracts sit in `shared/contracts/` and the plant setup script in `shared/scripts/`. For any of the seventeen skills, start at its `SKILL.md` under `skills/` and continue into that skill's `reference/` folder for detail. The manifest and the single declared connector, Fusion, are in `.claude-plugin/` and `.mcp.json`. This is the file layout of Anthropic's Claude for Manufacturing plugin.